"Just handle it," Priya typed between clients at her physical therapy practice. She had already agreed to have the week's bills entered in her books and did not want to be asked about them again.

The ap-processor skill in Anthropic's Small Business plugin instructs Claude to ask again anyway. It has a coding gate, where the owner approves staging bills as unpaid, and a payment gate, where the owner approves paying them. Its Payment Run reference calls collapsing the two "the single worst thing this skill could do." The reason it gives is that an owner who says yes to bookkeeping has not said yes to money leaving.

The instruction is to ask twice, always, including when the owner says to just handle it. In Priya's case Claude is told to explain once why the second question still gets asked, and to put the payment question to her.